Starting a new VillageSQL (MySQL) extension with Claude takes two actions: installing a plugin and invoking its skill with a description of what to build. Phase 0 then opens automatically, and there the user describes the extension and confirms their environment. The plugin is VillageSQL Skills and the skill is `vsql-extension-builder`. Its marketplace listing offers this prompt as one that starts the full 7-phase workflow from scratch:

```
/vsql-extension-builder Build a JSON path query extension for MySQL
```